**Q: I left `discover` out of my `mcp_servers` entries for the Claude Office add-in and assumed it defaults to false. Why do some servers ask for sign-in and others don't?**

The default isn't fixed, because it depends on `headers`. In the Claude add-ins for Excel, PowerPoint, Word, and Outlook on a third-party platform, the optional `discover` field sets whether users sign in to that MCP server with OAuth. It defaults to `false` when the entry has `headers` and to `true` when the entry has none. Below, the first server defaults to `true` and offers a sign-in, while the second defaults to `false`:

```json
[
  { "url": "https://mcp.example.com/mcp" },
  { "url": "https://tools.example.com/mcp", "headers": { "X-Api-Key": "sk-tools-xxxxx" } }
]
```